Hannah's build system serves both a staging workspace and a production workspace in her Anthropic organization. One access rule admits the build system's outside identity to both, and she assumes the token it receives will therefore cover both at once.

It will not. A Claude API federation rule, the authorization rule that binds an external OIDC identity to Anthropic (a `BetaFederationRule` object in the beta API), mints an OAuth access token scoped to a single workspace where the rule is enabled. When the rule is enabled for more than one workspace, the caller chooses the workspace at exchange time. Hannah's build system therefore has to pick staging or production when it makes the exchange.

One condition applies to that choice. For rules enabled through `workspace_ids` or `applies_to_all_workspaces`, the target service account must be a member of the chosen workspace; it is implicitly a member of the default workspace.